**Anatomy of a C# MCP tool: `GetForecast`**

In the Model Context Protocol (MCP), a tool is a function that an LLM can call with the user's approval. The C# MCP SDK (the `ModelContextProtocol` NuGet package) declares a tool as a method marked `[McpServerTool, Description("...")]`, and each input parameter gets a `[Description("...")]` attribute of its own. The forecast tool of the weather server in the "Build an MCP server" tutorial (docs version 2026-07-28) shows the pattern:

```csharp
[McpServerTool, Description("Get weather forecast for a location.")]
public static async Task<string> GetForecast(
    HttpClient client,
    [Description("Latitude of the location.")] double latitude,
    [Description("Longitude of the location.")] double longitude)
{
    var pointUrl = string.Create(CultureInfo.InvariantCulture, $"/points/{latitude},{longitude}");
    using var jsonDocument = await client.ReadJsonDocumentAsync(pointUrl);
    var forecastUrl = jsonDocument.RootElement.GetProperty("properties").GetProperty("forecast").GetString()
        ?? throw new Exception($"No forecast URL provided by {client.BaseAddress}points/{latitude},{longitude}");

    using var forecastDocument = await client.ReadJsonDocumentAsync(forecastUrl);
    var periods = forecastDocument.RootElement.GetProperty("properties").GetProperty("periods").EnumerateArray();

    return string.Join("\n---\n", periods.Select(period => $"""
            {period.GetProperty("name").GetString()}
            Temperature: {period.GetProperty("temperature").GetInt32()}°F
            Wind: {period.GetProperty("windSpeed").GetString()} {period.GetProperty("windDirection").GetString()}
            Forecast: {period.GetProperty("detailedForecast").GetString()}
            """));
}
```

`ReadJsonDocumentAsync` is the server's own extension method:

```csharp
public static async Task<JsonDocument> ReadJsonDocumentAsync(this HttpClient client, string requestUri)
{
    using var response = await client.GetAsync(requestUri);
    response.EnsureSuccessStatusCode();
    return await JsonDocument.ParseAsync(await response.Content.ReadAsStreamAsync());
}
```

A forecast costs two calls to the National Weather Service API. The first goes to `/points/{latitude},{longitude}`, a path assembled by `string.Create` under `CultureInfo.InvariantCulture`. Its response holds the forecast's address in `properties.forecast`, and the method throws an exception when no such URL is provided. The second call follows that address and picks up `properties.periods`.

What the caller receives is a single string. Every period contributes its `name`, its `temperature` as an integer read by `GetInt32()` and labeled °F, its `windSpeed` followed by its `windDirection`, and its `detailedForecast`. The separator `"\n---\n"` stands between one period and the next.